**Q: I figured the Claude Tag API only blocks moving onto a restricted runner pool, so I tried clearing a channel's environment to get it off one. Why the 400?**

The block works in both directions. A restricted pool is a self-hosted runner pool that only some members may use. Putting a channel or workspace on one returns `400` with `runner_pool_restricted`, and so does changing or clearing the environment (`environment_id`) of a channel or workspace that's on one.

If the refused request also set the channel up, the `error_code` is `slack_channel_set_up_settings_refused` instead. To make the move, have an organization owner do it in claude.ai. The Claude Tag API is a beta for Claude Enterprise organizations only.